**`bedrock` profile for self-hosted Claude Managed Agents**

`bedrock`, as the `inference.provider` of a self-hosted Claude Managed Agents server, supports neither `web_search` nor `web_fetch`. Agents whose definitions list those tools run without them, and no error is shown. Fast mode starts out off. If the provider serves a model in fast mode, set `fast_supported` to `true` in that model's entry to enable it. Async tools work with `bedrock`, with one exception: in AWS GovCloud, leave out `async_tools` (`asyncTools` in Java and PHP, `AsyncTools` in C# and Go) when creating a session.